Checking a piece of content for accessible wording, headings, descriptive links, equivalent text and understandable instructions is a job covered by the Content Writer Skills - Automations.app plugin in the Claude marketplace. The review applies to written material and to visual material, and it makes no claim of formal compliance. The Agent Skill that does this is named content-accessibility-review.